**Two model problems, one error code**

A nonexistent model ID and a real model that your Anthropic organization has no access to get the same response from Claude Models on Google Cloud (Anthropic managed). Start by checking the `model` value in your request, for example `model="claude-opus-5-5"`, against the list of models and their IDs. In both cases the response is HTTP 404 with `not_found_error`, which Python code using the `AnthropicGoogleCloud` SDK client sees as a raised `NotFoundError`.